# Reference: the OpenShell sandbox-local policy API

Inside an NVIDIA OpenShell sandbox, the policy API answers at `http://policy.local`. NVIDIA's Policy Advisor guide from OpenShell v0.1.2 describes five endpoints, which an agent uses after a network request is denied.

**`GET /v1/policy/current`** gives the policy now in effect, formatted as YAML.

**`GET /v1/denials?last=10`** lists the latest network and L7 (application-layer) denials that this sandbox has seen, with the newest at the top. The entries are raw shorthand log lines. Every line shows timestamp, class, severity, action, host/port, binary and policy name, and denied events add a short reason. The guide says to read them directly, with no need to parse them into structured fields.

**`POST /v1/proposals`** submits a proposed policy change. The body holds an `intent_summary` plus one or more `addRule` operations, and each `addRule` contains a complete, narrow `NetworkPolicyRule`. The gateway returns a chunk ID for each operation it accepts.

**`GET /v1/proposals/{chunk_id}`** reports where one proposal stands at that moment:

| Field | Content |
|---|---|
| `status` | `pending`, `approved` or `rejected` |
| `rejection_reason` | the reviewer's free-form note, set only on reject |
| `validation_result` | the gateway prover's verdict on this chunk; may be empty |

**`GET /v1/proposals/{chunk_id}/wait?timeout=<seconds>`** holds the request open until the developer decides or time runs out. The timeout defaults to 60 seconds and is clamped to the range 1 to 300. When it expires, the reply has `status: "pending"` and `timed_out: true`. An approval adds `policy_reloaded`, true or false, which tells whether the local sandbox has already loaded a policy containing the approved rule. The guide directs agents to this endpoint instead of polling `/v1/proposals/{chunk_id}`.